**Availability of the Plugins API**

The Plugins API, which includes Update Plugin (`POST /v1/organizations/plugins/{plugin_id}`) for choosing which stored version of an organization-owned Plugin members are served, is available to Claude Enterprise organizations only. Claude Platform organizations, also known as Claude Console organizations, cannot use it. Organizations that have HIPAA readiness enabled cannot use it either.